The lead of a small mobile team has heard colleagues mention several different ways to extend Claude Code. He wants one tool whose advice covers them together, so that he doesn't have to research each kind separately.

The Claude Code Setup plugin fits because its recommendations span five categories of Claude Code automation:

1. MCP servers
2. Skills
3. Hooks
4. Subagents
5. Slash commands

Claude Code Setup, listed in the Claude marketplace on claude.com, looks at the project's structure, dependencies and patterns and suggests integrations in each of these categories. A general prompt such as "help me set up Claude Code" gets him the top 1-2 recommendations per category. If only one of the five interests him, he can name it, as in "what hooks should I use?"